Enterprise-tier anomaly detection, as Anthropic's Zero Trust for AI agents guide defines it, is "statistical anomaly detection with tunable sensitivity." Enterprise is the middle of the guide's three tiers and the one that most organizations with significant deployments should target. Implementation has three parts: applying statistical methods to identify unusual patterns, adjusting sensitivity to balance detection rate against false positives, and correlating anomalies across multiple metrics.